**`--add-dir` and `/add-dir` with untrusted folders**

`--add-dir` and `/add-dir`, the flag and the command for adding a folder in Claude Code, were changed in version 2.1.326 (November 16, 2026). In local terminal sessions they began showing the trust prompt for a folder that you have not trusted yet. `claude --bg` handles the case differently and refuses such a folder.